**DataCamp plugin for Claude: can it fetch only courses, or other content too?**

It covers more than courses. The tool list for the DataCamp plugin in the Claude marketplace includes a lookup tool for each of several kinds of DataCamp content. Courses and exercises have `get_course` and `get_exercise`. Blog content has `get_blog`, certifications have `get_certification`, and cheat sheets have `get_cheat_sheet`. The list also carries `get_code_along` for code-alongs and `get_competition` for competitions. These seven names share one pattern: `get_` followed by the type of content.